**curl command to fetch a telemetry destination from api.anthropic.com?**

*Just want something to paste. Direct Claude API, no cloud provider in between.*

Set `DESTINATION_ID` to the destination's ID (it starts with `tdst_`) and `ANTHROPIC_API_KEY` to your key, then run:

```bash
curl https://api.anthropic.com/v1/organizations/telemetry_destinations/$DESTINATION_ID \
    -H 'anthropic-version: 2026-10-21' \
    -H "Authorization: Bearer $ANTHROPIC_API_KEY"
```

That is Retrieve a Telemetry Destination, a GET request from the beta organization endpoints. The key travels as a bearer token in the `Authorization` header. On success you get a 200 response holding the destination's configuration, its state and its most recent delivery results. Claude Platform on AWS and Google Cloud (Anthropic managed) use different URLs and credentials for the same lookup.